The `project_id` filter on the List User Activity endpoint of the Claude Enterprise Analytics API is affected by the project activity fix scheduled for November 24, 2026. Filtered results can show higher `message_count` and `distinct_conversation_count` values, a later `last_activity_date`, and more users. Without the filter, some of the added messages count in `chat_cowork_unified_metrics.sessions.message_count`. A user's chat `message_count` can therefore be higher with the filter than without it. The fix covers data for November 20, 2026 (UTC) and later.